# Questions and answers: the engineer's job when agents work in teams

These answers reflect Anthropic's 2026 Agentic Coding Trends Report.

**What change does the report predict for agent workflows?**
Under Trend 2, "Single agents evolve into coordinated teams," it predicts that multi-agent systems will replace single-agent workflows. Organizations in 2026 are expected to put multiple agents to work together on task complexity that was difficult to imagine just a year before. The performance gains come from parallel reasoning across separate context windows, where a single agent would process everything sequentially through one.

**Which new skills does that call for?**
Three are named: task decomposition, agent specialization and coordination protocols.

**Do the tools have to change too?**
Yes. The report says two kinds of tooling will be required. Development environments need to show the status of multiple concurrent agent sessions, and version control workflows need to handle agent-generated contributions that arrive simultaneously.

**Does the human role shrink as capabilities grow?**
The report argues that it remains central even as AI capabilities expand. In its words, "The shift is from writing code to reviewing, directing, and validating AI-generated code."

**How does earlier engineering experience figure in that role?**
The report quotes one of Anthropic's engineers, who tied the use of AI to judgment built through hands-on work: "I'm primarily using AI in cases where I know what the answer should be or should look like. I developed that ability by doing software engineering 'the hard way.'"